A faster route than velocyto to spliced and unspliced RNA counts, according to the veloVI reference in the scvi-tools skill of Anthropic's bio-research plugin, takes the FASTQ files `R1.fastq.gz` and `R2.fastq.gz` as input and uses kallisto. The full command is `kb count --workflow lamanno -i index.idx -g t2g.txt -c1 spliced_t2c.txt -c2 unspliced_t2c.txt -x 10xv3 -o output R1.fastq.gz R2.fastq.gz`. The tool behind it is kb-python, also written kallisto|bustools.